**Question:** I have the ID of one organization webhook endpoint. Which Anthropic Go SDK calls fetch, edit and remove it? I expected the edit to be a PATCH or PUT.

**Answer:** The edit is a POST. Three beta methods on `client.Beta.Organization.Webhooks` share the path /v1/organizations/webhooks/{webhook_endpoint_id}: `Get` sends GET, `Update` sends POST and `Delete` sends DELETE. Each one takes a context, a `webhookEndpointID` string and its own params struct.

```go
client.Beta.Organization.Webhooks.Get(ctx context.Context, webhookEndpointID string, query anthropic.BetaOrganizationWebhookGetParams) (*anthropic.BetaOrganizationWebhookEndpoint, error)

client.Beta.Organization.Webhooks.Update(ctx context.Context, webhookEndpointID string, params anthropic.BetaOrganizationWebhookUpdateParams) (*anthropic.BetaOrganizationWebhookEndpoint, error)

client.Beta.Organization.Webhooks.Delete(ctx context.Context, webhookEndpointID string, body anthropic.BetaOrganizationWebhookDeleteParams) (*anthropic.BetaDeletedOrganizationWebhookEndpoint, error)
```

Reading and updating return the same endpoint type, while deleting returns `*anthropic.BetaDeletedOrganizationWebhookEndpoint`.